Zoom GraphQL, as described in the GraphQL guidance of the partner-built Zoom plugin for Claude (`graphql-queries.md`, in the anthropics/knowledge-work-plugins repository), should be treated as an alternative query surface. The guidance pairs this with a warning in these words: "Not all REST resources are available." A resource that Zoom offers through its REST endpoints may therefore be missing from GraphQL.